Felix, a graduate student in a research lab, received a replacement laptop and copied his Claude Code settings over. The lab uses Claude Models on Google Cloud (Anthropic managed), the Claude API that Anthropic runs through a Google Cloud project. His first session ended with `Could not load Google Cloud credentials`.

The remedy is to repeat the setup step that creates Application Default Credentials, the Google Cloud credentials Claude Code signs in with. Felix uses a Google account, so he runs this and picks the account that has the `roles/claude.user` role:

```bash
gcloud auth application-default login
```

If `GOOGLE_APPLICATION_CREDENTIALS` is set, he unsets it, since Claude Code would otherwise use the file it names and ignore the credentials the command saves.

The lab's build server authenticates with a service account key file. The same error there calls for a new key, with `GOOGLE_APPLICATION_CREDENTIALS` set to that file's path.